**Someone told me a Claude task budget is just `max_tokens` set to 64,000. I'm using Claude Opus 5.6 with tools from Ruby. Is that how it's configured?**

No, a task budget is its own setting. It is a beta feature, and in the Anthropic Ruby SDK it goes inside `output_config` as `task_budget`, a hash with `type: :tokens` and a `total`. The request must use `client.beta.messages.create` and list the beta `task-budgets-2026-03-13`, since `betas:` is valid only on `client.beta` methods. `max_tokens` is passed alongside it with its own value:

```ruby
response = client.beta.messages.create(
  model: :"claude-opus-5-6",
  max_tokens: 16000,
  output_config: { task_budget: { type: :tokens, total: 64_000 } },
  tools: [...],
  messages: [...],
  betas: ["task-budgets-2026-03-13"]
)
```